To make a list of text chunks searchable by exact keyword in Python, loop over the chunks, pass each one to `add_document()` as `{"content": chunk}`, and then call `search()` with the user's question.

```python
store = BM25Index()

for chunk in chunks:
    store.add_document({"content": chunk})

results = store.search("What happened with INC-2023-Q4-011?", 3)
```

The object holding the chunks here is an instance of `BM25Index`, the BM25 (Best Match 25) lexical search store from the retrieval-augmented generation (RAG) material in the Claude Academy course "Claude with Amazon Bedrock".